**Closing the single-run bypass of the plugin marketplace allowlist**

An organization that allowlists plugin marketplaces may find that a user can get around the list for one run by launching Claude Code with `--plugin-dir`, `--plugin-url`, `--agents` or `--mcp-config`. On v2.1.193 or later, an administrator blocks this by adding `{"disableSideloadFlags": true}` to `managed-settings.json`; the Boolean is `false` by default and managed-only. A launch with those flags then ends at startup in an error that names them. Exceptions include what the `allowedMcpConfigFlagServers` setting permits and cloud sessions, which start anyway.